**Can my agent gain a tool mid-session without editing `tools`?**

*I've always assumed that giving Claude a new tool means changing the `tools` array and accepting a full prompt cache rebuild. Still true?*

Not necessarily. Modifying the top-level tool definitions does invalidate the entire prompt cache, but the Claude API offers another route on models that support mid-conversation system messages. Append a `{"role": "system"}` message and send the tool's definition in a `tool_addition` block inside it. The same block handles both adding a tool and changing an existing tool's definition.

The feature is in beta. It needs the `inline-tools-2026-09-15` beta header and a platform that accepts that header. In some cases it still causes a cache miss. Claude Sonnet 5 can't use this route, because it lacks mid-conversation system messages.